# The investment-proposal Skill: An Overview

Anthropic's GitHub repository anthropics/financial-services contains a plugin called meeting-prep-agent, and one of that plugin's skills is `investment-proposal`. A skill here is a file of instructions, `SKILL.md`, that tells Claude how to carry out a task. This one creates professional investment proposals for prospective clients. It is meant for pitching new clients or presenting a new investment strategy, and it covers the firm's approach, the proposed allocation, the expected outcomes and the fee structure.

Five phrases trigger the skill: "investment proposal", "prospect presentation", "pitch new client", "proposal for [client]" and "new client presentation".

The work runs in four steps. Claude is told to gather context about the prospect, build the proposal's structure, customize it to that prospect and then produce the output.

The second step divides the proposal into six sections, each with a set length:

| No. | Section | Length |
|---|---|---|
| I | About Our Firm | 1 page |
| II | Understanding Your Needs | 1 page |
| III | Proposed Investment Strategy | 2-3 pages |
| IV | Expected Outcomes | 1-2 pages |
| V | Fee Structure | 1 page |
| VI | Getting Started | 1 page |

Only the strategy and outcomes sections may run beyond a single page.

The fourth step names three deliverables. The first is a PowerPoint presentation of 12-15 slides that carries the firm's branding. The second is a PDF version to leave behind with the prospect. The third is a one-page summary for the follow-up email.